A product manager at a small logistics software company wants to try Claude Fable 5.2 for route-planning summaries. She has heard that Anthropic's most capable models are restricted and assumes her team needs special approval first.

Her team can begin without joining a limited access program. All commercial customers can use Claude Fable 5.2, Claude Fable 5.1, and Claude Fable 5 under the standard policies for Covered Models, which are Claude models that Anthropic designates for additional safeguards because of their capabilities. The restriction to approved partners applies to Claude Mythos 5.2, Mythos 5.1, and Mythos 5.

Under the standard policies, prompts and model completions are retained for at least 30 days by default and then deleted automatically, unless they are subject to a safety investigation or Anthropic is legally required to maintain them. Automated safety systems assess the retained data to flag harmful content.